**Is `assist` the mode of the legal-clinic client-letter skill where Claude writes the letter outright?**

Yes. The `client-letter` skill in the legal-clinic plugin of anthropics/claude-for-legal reads a `pedagogy_posture` value from the supervisor's guide for the practice area, and that value governs who does the drafting. When it is `assist`, the skill instructs Claude to produce the letter and to flag items that need the student's review. The student's role in this posture is to edit the draft, and the learning is meant to come from reviewing it. The other two postures, `guide` and `teach`, ask the student to do the drafting first.